**What Zoom's `drawImage()` returns**

`drawImage()`, the Zoom Apps SDK Layers API method that draws static images, resolves to an object of the shape `{ imageId: string }`. The partner-built Zoom plugin's Layers API reference, in Anthropic's knowledge-work-plugins repository, explains that this ID is the value later given to `clearImage()` in order to remove that image.

```javascript
const { imageId } = await zoomSdk.drawImage({
  imageData,
  x: 0, y: 0,
  zIndex: 0
});
await zoomSdk.clearImage({ imageId });
```